# Questions about git traffic in Claude Code self-hosted environments

Self-hosted environments run Claude Code cloud sessions on your infrastructure. They are in public beta on Team and Enterprise plans and off by default. A runner is the process you deploy, and it spawns a child Claude Code process for each session.

**How does the repository get onto the host?**
The runner clones it from your git host over HTTPS or SSH and pushes the same way. Your deployment supplies the credentials, which can be minted per session.

**Can git traffic go through Anthropic?**
Yes, for github.com. When you use the Anthropic git proxy, git traffic for repositories hosted there is routed through `api.anthropic.com` instead.

**Which process connects when a git command runs mid-session?**
The child does. It makes its own outbound calls for in-session git commands and for model inference, and it holds the session's event stream to `api.anthropic.com`. Under Anthropic-managed git, the child also opens a WebSocket to `api.anthropic.com` that carries github.com traffic from `git` and `gh`.

**Does a self-hosted Agent Proxy change that WebSocket?**
It takes over the job. The Agent Proxy is a proxy in your network that adds saved credentials to sessions' requests (public beta, needs Claude Tag). With Anthropic-managed git, it relays GitHub traffic to Anthropic in place of the child's WebSocket connection, so Anthropic receives what it relays. What Anthropic receives from the proxy can include secrets that sessions send.

**Where does the checkout live?**
Checkouts, build artifacts and the files a session creates or modifies stay on machines you provision. The conversation, meaning prompts, responses and tool results, goes to `api.anthropic.com`.